Mateo inherited a repository whose Claude Code setup was built by five people over many months. He suspects leftover clutter and plans to spend a day auditing it file by file.

The `/doctor` command, run inside a Claude Code session, performs that kind of setup checkup. It looks at installation health and finds invalid settings files. It flags unused extensions and duplicate subagent names within the same directory. It also identifies content in a checked-in `CLAUDE.md` instruction file that Claude can derive from the codebase.

```
/doctor
```

The checkup goes further than reporting: it proposes fixes, and it asks before applying them, so Mateo decides what changes. The similarly named terminal command `claude doctor` is different, since it only prints read-only diagnostics and starts no session.